A freelance bookkeeper is preparing a cash forecast for a design studio whose clients pay through PayPal and Stripe. She wants only money that is still owed to count as future income.

The cash-flow-snapshot skill in Anthropic's Small Business plugin gives Claude a rule and a fallback. The rule is to filter the QuickBooks accounts receivable (AR) rows before computing inflows:

```
balance_due > 0
```

The fallback applies if the connector doesn't expose `balance_due`. In that case Claude is told to subtract known PayPal/Stripe settlements from the invoice total before including the invoice.

The skill's `gotchas.md` file gives the reason: QuickBooks sometimes shows USD 0-balance invoices in AR aging exports, and including fully paid invoices inflates inflow projections.